Arjun, a backend developer at an insurance software vendor, sees no recent activity on his Anthropic API key, although he uses Claude Code daily and the key is still set. He suspects a broken configuration.

Nothing is broken. His computer's managed settings name the company's organization in `allowedAdminConsoleOrgUUIDs` (Claude Code 2.1.336 or later), and Arjun is signed in. While a developer is signed in, the computer follows the Enterprise Admin Console. The connection is the provider or gateway that the admin set on the console's **Connection** page. While Claude Code uses it, requests go there and Claude Code doesn't use the key.

If Claude Code doesn't use that connection, a key for the Anthropic API stays unused, but a key beside an address that's set on the computer still works. Hooks and MCP servers still get `ANTHROPIC_API_KEY` and `ANTHROPIC_AUTH_TOKEN`.